Four needs come up while an agent shortens waits with the claude-api skill's `latency-optimize` workflow: understanding a possible change, timing something, weighing many changes on an eval, and timing one Claude API request shape without the app. Each has its own file beside the workflow's guide, three reference files and one script, meant to be opened when the need arises and not before. In the same order, they are `levers.md`, `measuring.md`, `search.md` and `latency_probe.py`, and their shared directory is `shared/latency-optimization/`.